A team leader who wants to understand what shifts when colleagues stop using AI individually and start working with shared agents, and which norms make those shared agents useful, can find that material on Claude Academy. The relevant lesson follows the Lantern team, a made-up group about to ship a health tracker app, and shows how solo AI use affects their work as headcount rises. It is called "Why multiplayer AI matters" and belongs to the course "Building effective human-agent teams."